The pitch-deck skill in Anthropic's anthropics/financial-services repository, which populates investment banking PowerPoint templates from source data, gives Claude a two-part instruction on logos. Claude is to use the logo file provided in the task materials. If the materials include no logo, Claude is to flag the gap to the user with the text "[LOGO NOT PROVIDED - please supply company logo]".